Mei keeps the books for a language-learning startup whose Claude usage runs through a Console organization. The company's developer built her a PHP budget page, and she asks why the spending ceiling that comes with their usage tier is typed in by hand when the other limits load automatically.

It can be loaded too. Version 0.59.0 of the Anthropic PHP SDK, released on 2026-10-15, began returning a Console organization's usage-tier spend cap as a spend limit. After upgrading to 0.59.0 or later, the developer can read the cap from the spend limits and delete the hard-coded number.

This particular spend limit is read-only. Mei's page can display the usage-tier cap, but it should not offer an edit control for it, because the value is returned for reading and cannot be changed as a spend limit.